Logging when an upload will expire takes one read of the upload's result. A `null` there means that the Claude Files API file has no expiry, as long as the call went through `client.Files` without a beta header, which needs Anthropic C# SDK 12.41.0 or later. Under the old `files-api-2025-04-14` header, a file with no expiry does not get the field at all.

```csharp
FileMetadata report = await client.Files.Upload(new FileUploadParams
{
    File = new BinaryContent
    {
        Stream = File.OpenRead("report.pdf"),
        FileName = "report.pdf",
        ContentType = new("application/pdf"),
    },
    ExpiresInSeconds = 3600,
});
Console.WriteLine($"{report.ID} {report.ExpiresAt}");
```

The property being read is `FileMetadata.ExpiresAt`.